# The Claude Tag API: purpose, access, and request shape

The Claude Tag API gives an organization's own software control over how Claude works in Slack channels. A program can set up a channel for Claude, switch Claude Tag on or off there, give it instructions and a model, and check which settings end up applying. The API is in beta, and only organizations on a Claude Enterprise plan can use it.

Access starts with an API key, which nobody but the organization's primary owner can create. The primary owner makes it in claude.ai under **Organization settings > API** and gives it two scopes, `read:claude_tag` and `write:claude_tag`. The write scope reaches further than channel settings: its holder can also change credentials and network access, and delete a channel's data. For that reason, few people should hold such a key.

All paths begin with `https://api.anthropic.com/v1/organizations/claude_tag`. Requests carry these headers:

- `x-api-key`, holding the key (for example, `$ANTHROPIC_API_KEY`)
- `anthropic-version: 2026-10-21`
- `anthropic-beta: experimental-claude-tag-2026-10-21`
- `content-type: application/json`, on POST requests that send a JSON body

A channel's configuration travels in a `settings` object with six possible fields. `enabled` takes `true` or `false` and decides whether Claude is on. `instructions` holds up to 8,192 characters of guidance that Claude reads in every session. `model` picks the model that new sessions start on, and `environment_id` picks the environment that sessions run in. `guest_policy` covers Slack guests and channels shared with another company, while `reply_mode` determines when Claude replies. Certain values are unavailable in some channels or organizations.